**Which library, which address, which model?**

Reaching Claude with OpenAI-style code raises three questions. The library must be one of OpenAI's official SDKs. The address, set as the SDK's base URL, is `https://api.anthropic.com/v1/`, the Claude API endpoint. The model name must identify a Claude model, and `claude-opus-5-6` is one valid choice. With these in place, plus a Developer API key from the Claude Console for authentication, requests are handled by Anthropic's OpenAI SDK compatibility layer.